**Cost per completed task when evaluating an upgrade**

Cost per completed task is what a finished piece of work costs, and it is the basis for comparing Claude models, in place of price per token. It also governs upgrades. In Anthropic's internal coding tests, most moves to a newer version cost less per solved task. A newer model can push cost per task up as well as down, however, so run it on your own tasks before switching.